Shipt is a plugin in the Claude marketplace, listed at claude.com/marketplace/plugins/shipt. A user adds it to Claude with the "Add to Claude" button on that listing, which opens in a new tab. The listing describes Shipt in one line: "Groceries and more, delivered same-day from your favorite local stores." That wording is the listing's own description, and it presents Shipt as same-day delivery of groceries and other goods from local stores.